**`authorization_servers` in a Claude connector's metadata**

`authorization_servers` is the field in a remote MCP server's protected resource metadata (RFC 9728) that tells Claude which authorization server to use. It must list the authorization server's issuer URL. The field can hold more than one entry, but Claude uses the first and does not fall back to the later ones, so the primary issuer belongs at the top. This is one of the points where Claude's OAuth client is more specific than the MCP authorization specification.